**Worked example: studying one verse with the Quran.ai plugin**

Suppose a student wants to understand a single ayah, or verse of the Quran, using Quran.ai, a plugin in the Claude marketplace. Each part of the task can be matched to a feature that the plugin's listing describes.

1. **Reading.** The student wants to see the passage. The plugin comes with an interactive AI-powered reader for the Mushaf, the written copy of the Quran.
2. **Text and translation.** Next comes the wording of the verse. The listing says that responses rest on verified Arabic Quran text and on translations, taken directly from quran.com and quran.org's canonical sources.
3. **Language.** One word is unfamiliar. Word-by-word meaning addresses what it means, root morphology addresses how it is built from its root, grammar addresses its role in the sentence, and concordance addresses where else it occurs. The listing groups these four under "deep Quranic language analysis."
4. **Commentary.** The student then asks how the verse has been explained. That is the role of tafsir, or Quranic commentary, and the listing names authentic tafsir among the materials that the plugin draws from the same two sites.
5. **Checking.** Finally, the student wants to trace the answer back. According to the listing, every source is cited and each ayah that a response references is linked.